**Loading a skill in three stages**

An agent that supports Agent Skills does not read everything in every skill folder at once. It first learns what skills exist from their names and descriptions, then reads a skill's complete instructions once a task matches, and finally carries those instructions out. These steps are called discovery, activation and execution, in that order, and the overall loading approach is known as progressive disclosure.